Every night a podcast platform sends episode transcripts to Claude for summaries as one bulk submission. Its morning producers use a chat tool with a long style-guide prompt, and a developer tries slipping an empty priming call for that prompt into the nightly bundle. The Claude API refuses it.

The bundle is a Message Batches request, and the priming call is a prompt cache pre-warm, meaning a request with `max_tokens: 0` that writes the cache without producing a reply. The two do not combine: `max_tokens: 0` inside a Message Batches request is an `invalid_request_error`.

Send the pre-warm as its own non-streamed request, `client.messages.create(...)` in the Python SDK, with `cache_control` on the style-guide system block. Time it just before producers log in, because the cache TTL applies to pre-warmed entries: 5 minutes by default, or one hour with `ttl: "1h"`.